**Q: Tool list for the Instant Website plugin by WeInc?**

Instant Website by WeInc, listed in the Claude marketplace, provides eight tools:

- `instant_website` makes the site.
- `publish_website` puts it live.
- `read_website` and `edit_website` are for changing the words.
- `check_domain` checks whether a name is free.
- `connect_domain` lets the site use a domain you own.
- `my_websites` and `website_details` complete the set.

Making and publishing are separate tools, which matches how the plugin works: you see a private preview in the chat first, and nothing goes public until you say yes. Using your own domain is part of a paid WeInc plan.